The `Error` state is one in which NVIDIA OpenShell can neither start nor stop a sandbox, so `on-work.sh` in the claude-quickstarts `openshell/` demo deletes it, logging `is in Error and cannot be stopped: deleting it, /workspace included`. Two causes lead there. The main process, `sleep infinity`, may have died, most likely killed by the agent, which runs as the same user; the session's next message then gets a new sandbox with an empty `/workspace`. Or `sandbox create` failed after the gateway accepted it, as with an image it cannot pull; the session is then stuck, so fix the image and create a new session.